**Q: My Claude Managed Agents job has exactly one result, a pricing dataset. I was going to send a message describing it and hope for the best. Is there a better way to start the run?**

Start it with an outcome. An outcome is the default kickoff when the job produces one checkable deliverable, such as an artifact, a report, a PR or a dataset. You supply a rubric, and the harness grades the work against it and iterates.

Write rubric criteria that are explicit and that can each be graded independently. "A good report" gives the grader nothing to check, whereas "a CSV with a numeric `price` column per SKU" does. Having no rubric yet is no reason to skip the outcome: draft a starter from your task description and tune it later.